**Q: What goes in the frontmatter of a slash command that asks questions and then acts on the answers?**

A Claude Code slash command is a Markdown file with optional YAML frontmatter. In the example commands of the interactive-commands reference, from the plugin-dev plugin's command-development skill (anthropics/claude-plugins-official), the `allowed-tools` frontmatter field lists `AskUserQuestion`, the tool that asks the questions, next to the tools that act on the answers.

The example that confirms before deleting cached data pairs it with Bash:

```markdown
---
description: Command with confirmation
allowed-tools: AskUserQuestion, Bash
---
```

Examples that generate configuration files from the answers use `allowed-tools: AskUserQuestion, Write`, and the conditional workflow example lists `AskUserQuestion, Read, Write`.